# Compile-Time and Runtime Detection in Zoom Meeting SDK Linux Bots

A bot that must work across several versions of the Zoom Meeting SDK for Linux can learn about its SDK while it is being compiled or while it is running. The scenarios guide in the partner-built Zoom plugin of anthropics/knowledge-work-plugins shows a technique for each moment, and its resilient bot checklist advises detecting the SDK version at compile time or runtime.

Compile-time detection relies on the preprocessor. The guide compares a version macro with the number 51500, which stands for v5.15.0, and defines `USE_OBF_TOKEN` when the SDK is at that version or later:

```cpp
// Version detection at compile time
#if ZOOM_SDK_VERSION >= 51500  // v5.15.0
    #define USE_OBF_TOKEN
#endif
```

The preprocessor also helps with struct field renames, one of the common breaking changes that the guide lists. Its example is `withoutloginuserJoin` changing to `withoutLoginUserJoin`, which a developer mitigates with `#ifdef` or by updating the code.

Runtime capability testing asks the SDK whether a feature can be used:

```cpp
bool test_raw_recording() {
    auto* ctrl = meeting_service->GetMeetingRecordingController();
    return ctrl && ctrl->CanStartRawRecording() == SDKERR_SUCCESS;
}
```

Two conditions must both hold for raw recording to count as available. The pointer from `meeting_service->GetMeetingRecordingController()` must not be null, and `CanStartRawRecording()` must give back `SDKERR_SUCCESS`. This applies the checklist rule to always check capabilities before calling methods.

The same checklist adds two more rules. Raw data should use heap memory mode, which the guide's transcription bot sets for audio with `init_params.rawdataOpts.audioRawDataMemoryMode = ZoomSDKRawDataMemoryModeHeap;`. Testing should be done against the actual SDK headers, not documentation examples.